Hana is a landscape architect working on a city park and a private garden at the same time. Before she brings her history from another assistant over to Claude, she has three questions. Will she have to repeat her preferences in every chat? Will details of one job turn up in the other? Can she correct something that was remembered wrong?

Anthropic's memory import page, claude.com/import-memory, speaks to all three under the heading "Memory that understands how you work." It says that Claude learns a user's preferences across conversations. It says that Claude keeps project context separate so nothing bleeds together, which bears on the park and the garden. It also says that Claude lets users see and edit everything it remembers, so Hana can look over what is in memory and change an entry that is wrong.